# Design note: which driver text reaches Claude unfiltered

The beta browser toolset in Anthropic's Python and TypeScript SDKs builds each `tool_result` from what the driver, the class operating the browser, gives it. Little of that text is altered, so the driver's author controls what Claude sees.

**URLs.** Three kinds of URL pass through as the driver wrote them: tab URLs, download URLs and the URL returned by `navigate`. That last one arrives in a `BetaBrowserNavigateResult` and is displayed as `Navigated to {url} — {title} (HTTP {status})`. No parsing happens. The cleanup consists of replacing line breaks and other control characters with spaces, trimming both ends and truncating at 4,096 characters. As a result, Claude can read the payload of a `data:` URL, the path in a `file:` URL, and any username or password embedded in a URL.

**Local paths.** Paths are not masked in a member's error text, in the line returned by an action like `left_click`, in the error of a failed download, or in the message of a dismissed dialog. A `ToolError` raised by the URL policy, the file policy or the `confirm` callable is likewise delivered verbatim. Drivers should catch exceptions and raise `ToolError` with their own path-free text.

**Refusals and dialogs.** `BetaNavigationRefused` and `BetaDialogDismissed` entries are not API state changes, so they appear as text separate from the `browser_state` block that describes tabs. Refused navigations collapse into a single line without a URL. Up to three dismissed dialogs are listed individually, followed by a count of the rest.

**Images.** `screenshot` and `zoom` return a `BetaScreenshotResult`, which becomes one image block.